**Q: How long can I leave a Claude Managed Agents session and still pick it up again?**

A session resumes from its checkpoint until its sandbox is 30 days old. In Claude Managed Agents, a session is one running agent instance that holds conversation history and sandbox state, and the sandbox is the Linux container that Anthropic runs server-side. The key limits in `cma-primitives.md`, the inventory in the anthropics/launch-your-agent repository, list sandbox state as lasting 30 days from sandbox creation. The clock therefore runs on the sandbox's age: if a sandbox was created 20 days ago, about 10 days of that window remain for resuming the session from its checkpoint.